While Claude Code works through a batch of failing tests, Tomasz scrolls up to reread an earlier stack trace. He wants to stay on that trace instead of following each new line of output to the end of the conversation. He uses fullscreen rendering.

The Boolean setting `autoScrollEnabled` governs this. Its default, `true`, makes the conversation follow new output to the bottom in fullscreen rendering. Set to `false`, it leaves Tomasz where he scrolled while Claude keeps working, and permission prompts still appear below the transcript.

```json
{
  "autoScrollEnabled": false
}
```

Any settings file accepts the key: user, project, local, or managed. He can also change the **Auto-scroll** row in `/config`, which shows when fullscreen rendering is on and saves the key to user settings.